For Azure AI Foundry, Claude Desktop on 3P (third-party) has a setting for the directory (tenant) ID of an Entra ID app registration. The registration in question is the one that has the Cognitive Services scope. The ID is entered as a string under "Entra ID tenant ID", a setting that Claude Desktop has offered since version 1.9255.0 through the managed-configuration key `inferenceFoundryTenantId`.